**Q: Where on disk does the commercial-legal plugin keep its matter data?**

The commercial-legal plugin in Anthropic's claude-for-legal repository stores it under `~/.claude/plugins/config/claude-for-legal/commercial-legal/`. That directory holds `CLAUDE.md`, the practice-level practice profile, and a `matters/` directory. Inside `matters/`, every matter has a folder named after its slug, the short name that identifies the matter. Each closed matter has its own folder under `_archived/`, where it is readable but not active.

```
~/.claude/plugins/config/claude-for-legal/commercial-legal/
├── CLAUDE.md
└── matters/
    ├── <slug>/
    └── _archived/
        └── <slug>/
```

A matter with the slug `vendor-xyz-nda` lives at `matters/vendor-xyz-nda/`, and at `matters/_archived/vendor-xyz-nda/` once it is closed.